**Finding the sample inputs for the Managed Agents notebooks**

Input CSVs, supporting assets and planted-trap fixtures for Anthropic's Claude Managed Agents notebooks all sit in one place. The CSVs and assets serve the applied cookbooks, while the planted-trap fixtures are what the guided tutorials read from. Within `managed_agents` in the anthropics/claude-cookbooks repository, that place is the `example_data/` folder. To see how the folder is laid out, open its directory map, `example_data/OVERVIEW.md`.